The Rate Limits API was built for administrators on Claude Platform. Anthropic released it on April 24, 2026, and it let them query rate limits programmatically, that is, from code. The limits it reported were the ones configured for the administrator's organization and the ones configured for that organization's workspaces.